An administrator's list of approved Slack channels might mix new channels with ones where Claude was configured earlier. The configured ones lose nothing when Claude is turned on through the same step: their remaining settings are preserved. That step is Claude Tag channel setup with `enabled` as `true`, a field named `Enabled` in C# and Go, and a channel that is already set up holds on to everything else it stores. Channel setup is part of the Claude Tag API, available in beta to Claude Enterprise organizations only.